`client.user_profiles.retrieve(profile_id)` is the Anthropic Python SDK call that a platform repeats once per user profile ID to check zero data retention (ZDR) approvals on the Claude API. The profiles belong to end customers, the platform's customers who applied to Anthropic for ZDR. The approval status is found in `profile.programs`:

```python
client = anthropic.Anthropic()

profile = client.user_profiles.retrieve(profile_id)

print(profile.programs)
```

Listing user profiles can't replace these calls, since the list call leaves the status out.